**I signed back in to the Claude add-in and my Excel chat history is empty. Did logging out wipe it?**

No. Logging out of the Claude Office add-in doesn't delete Excel, PowerPoint or Word conversations. They drop out of chat history when you sign in with different connection details: another gateway URL, Microsoft Foundry resource, Google Cloud project or AWS account. The same thing happens when your IT team adds or removes a gateway in front of Foundry or Vertex AI.

Sign in with the earlier details and the conversations show up again. They still count toward each app's limit of 50 while hidden, so the oldest can be deleted as you save new ones. Claude for Outlook differs: logging out permanently deletes its saved conversations.